Getting a suggested security patch into the code, or into a pull request, is a distinct step that the user has to ask for. Claude then does it as its own request, in view of the user. Nothing is applied, committed or pushed while the patch files are being generated. That division describes the "Suggest patches" job in Anthropic's Claude Security plugin for Claude Code.